The guideline-generation skill in Tribe AI's Brand Voice plugin for Claude Cowork has a synthesis step in which all findings are merged into one unified guideline document. That document follows the template stored in `references/guideline-template.md`. Its key sections include a "We Are / We Are Not" table for brand identity, Voice Constants vs. Tone Flexes for what stays fixed and what adapts, and a Tone-by-Context Matrix.